A developer at a knitting-pattern generator plans a daily digest of the cases that Anthropic sends for review. The mock-up has a box labeled "what the user asked" and another labeled "what Claude replied", both to be filled from the case list.

Those two boxes need a different route. In the beta Safety Cases API, part of the Compliance API, the `read:compliance_review_cases` scope lists and reads Safety Cases and Safety Notices. Neither kind of record ever holds a message's prompt or response. A Safety Case carries fields such as `id`, `status`, and `policy_categories`, and its `transcripts` entries contain an `item_id`, but the text of the conversation is absent.

To read a flagged message on Claude Platform, the caller gets an access token. The digest therefore has two stages: list the Safety Cases with the Console Admin API key, then get an access token for reading the flagged messages.